A team planning capacity for an agent that asks a stronger model for advice has to treat the two models separately. On the Claude API, the beta advisor tool runs the advisor model as its own sub-inference, and arrangements made for the executor model do not extend to it. However many tokens a consultation uses, none are deducted from the executor's task budget. Likewise, a commitment on the executor does not cover consultations: getting Priority Tier for them requires that the organization hold a Priority Tier commitment on the advisor model too.